**Decision guide: does this Claude API tool need special handling for prompt caching?**

Prompt caching reuses a request prefix, marked by a `cache_control` breakpoint, across calls to the Claude API. Before adding a tool to a cached agent, work through these questions.

**Is it bash, text editor or memory?** Then nothing extra is required. Bash is an ordinary client tool as far as caching goes. The same is true of the text editor tool and of the memory tool: none of them interacts with the cache in a special way. Treat them as regular entries in `tools`, where a marker on the last tool caches all the definitions up to that point.

**Is it the computer use or browser use toolset?** Placement of the marker is the thing to get right. A toolset is one entry in `tools` whose members load as a single definition, so `cache_control: {"type": "ephemeral"}` belongs on the toolset entry itself. A member's `configs` entry does not accept it.

**Is it a tool the agent will rarely need, one among many?** Defer it with `defer_loading` and let the tool search tool surface it. What tool search discovers enters the conversation as `tool_reference` blocks, leaving the cached prefix as it was. A conversation can begin with a small cached set of tools, gain more as the work demands, and keep the same cache hit on every turn.

**Does the plan involve editing a tool definition between turns?** Reconsider it for any tool on this list. Modifying tool definitions invalidates the tools, system and messages caches at once.